A freelance developer building a browser-based tutoring tool finds that her video call does nothing: no error appears, but no camera or sound starts either. She had rearranged the setup calls to tidy her code.

The video-sdk/web skill of the Zoom plugin, in Anthropic's knowledge-work-plugins repository, explains that the Zoom Video SDK for Web has a strict lifecycle and that violating it causes silent failures. The five steps must run in this order: create the client, initialize it, join the session, get the media stream, and start media.

```javascript
const client = ZoomVideo.createClient();
await client.init('en-US', 'Global', options);
await client.join(topic, signature, userName, password);
const stream = client.getMediaStream();
await stream.startVideo();
await stream.startAudio();
```

The stream in step four is retrieved only after the join in step three.